**Q: Which tools does the CoinDesk connector for Claude offer for crypto futures? I care about open interest and funding in particular.**

Futures make up the largest group in the CoinDesk Data & Indices Connector, with nine tools in its Claude marketplace listing:

- `fetch_futures_instruments`
- `fetch_futures_tick`
- `fetch_futures_ohlcv`
- `fetch_futures_oi_tick`
- `fetch_futures_oi_ohlcv`
- `fetch_futures_fr_tick`
- `fetch_futures_fr_ohlcv`
- `fetch_futures_orderbook`
- `fetch_futures_trades`

Two of the names contain `oi` and two contain `fr`, each in a `tick` form and an `ohlcv` form (open, high, low, close, volume). Those initials match open interest and funding rates, both of which the listing's description says are included in the connector's data.